Law students can use tools from other plugins, such as research verification, section-reference checks, document consistency checks or defined-terms checks, while their supervising attorney keeps control. In this arrangement the student runs the tool, uncertain points are flagged for the supervisor, and sign-off is required before anything leaves. Three details are written down per requested skill: its name, the situations for using it, and one of three supervision wrappers (always reviewer, only when flagged, never without supervisor). The legal-clinic plugin in anthropics/claude-for-legal sets this up in the cross-plugin checks step of `build-guide`.